A credential named "Customer records" that applies to `crm.example.com`, with its signing key kept in `private-key.pem`, takes one call in the Python SDK. The Claude Tag API (beta, Claude Enterprise organizations only) adds it to the Bundle whose `capp_` ID comes first. The type is `oauth2_jwt_bearer`, and `credential.id` on the returned object identifies the result.

```python
from pathlib import Path

import anthropic

client = anthropic.Anthropic()

credential = client.beta.organization.claude_tag.bundles.credentials.create(
    "capp_011CZkZjLP1cWxj5EtMmdgbq",
    display_name="Customer records",
    allowed_hosts=["crm.example.com"],
    auth={
        "type": "oauth2_jwt_bearer",
        "private_key": Path("private-key.pem").read_text(),
        "token_endpoint": "https://login.example.com/oauth2/token",
        "issuer": "crm-client",
        "audience": "https://login.example.com",
    },
)

print(credential.id)
```